**Q: A colleague says the concomitant therapy part of the NIH-FDA clinical trial protocol template has to line up with our eligibility criteria. Is she right?**

Yes. Section 6.5, "Concomitant Therapy," should be consistent with the medication restrictions in the inclusion/exclusion criteria listed earlier in the protocol. Fill it in if it applies to your trial, and otherwise note it as not applicable. When it applies, describe the data that will be recorded on permitted concomitant medications, supplements, complementary and alternative therapies, treatments and/or procedures. Say when that information will be collected, for example at screening or at all study visits. The template is an asset of the clinical-trial-protocol skill in Anthropic's anthropics/healthcare GitHub repository.